An eviction answer, demand letter, repair request and motion to stay are the documents shown as common for a housing practice when a law school clinic sets up Claude's legal-clinic plugin. For an immigration practice, the equivalents shown are a client declaration, a FOIA request, a motion to change venue and the asylum application, I-589. Both lists appear in Part 5 of the `cold-start-interview` skill in the anthropics/claude-for-legal repository, where the professor identifies the documents that `/draft` should have as templates.